Values like `https://api.example.com`, `api.example.com:443`, `*` and `*.github.io` can't be stored on a Claude Tag credential. The first two carry a scheme or port, the third stands alone, and the last covers unrelated owners, as `*.com` does. IP addresses, dotless names, unreachable hosts such as Anthropic's own, and overlaps with a port 443 block entry in any of the organization's Bundles (even a partial, method- or path-specific one) fail too. So do the prefixes `/` and `v1/data`. The beta, Enterprise-only Claude Tag API applies these refusals to `allowed_hosts` and `path_prefixes`.